A language-practice chat app stores each of Claude's replies as plain text. On the next Claude API request, its backend rebuilds the conversation from those saved strings and drops the reasoning that came back alongside the visible answer. The developer is migrating from an earlier generation to a current Claude model and asks whether this storage scheme can stay.

It should change. The dropped parts are thinking blocks, the pieces of a response that carry Claude's thinking. With current Claude models, each assistant turn should be appended exactly as the API returned it, with thinking blocks included and unchanged.

The history should also be append-only, meaning that new turns are added at the end and earlier ones are left as they are. The developer therefore saves the complete assistant turn and sends that same turn back in later requests.